A catering company's back-office agent must turn bookings into a costing workbook, a client proposal in Word, a tasting-day slide deck and a printable menu. The developer has begun writing long prompt text on how to build each file type.

Anthropic's pre-built skills for Claude Managed Agents already cover common document tasks in Excel, Word, PowerPoint and PDF. Each is an entry in the agent's `skills` array with `type` set to `"anthropic"` and the skill's name as `skill_id`. In the Python SDK:

```python
agent = client.beta.agents.create(
    name="Catering Agent",
    model="claude-opus-5-6",
    system="You prepare catering documents.",
    skills=[
        {"type": "anthropic", "skill_id": "xlsx"},
        {"type": "anthropic", "skill_id": "docx"},
        {"type": "anthropic", "skill_id": "pptx"},
        {"type": "anthropic", "skill_id": "pdf"},
    ]
)
```

Skills load on demand, and the agent uses them automatically when they are relevant to the task. Agent creation uses the `managed-agents-2026-04-01` beta.